**I've written plenty of normal Claude API tool loops. Is the content format different for async tool results? One of my slow tools returns `tool_reference` blocks.**

The format is mostly the same. A running result (one with `"status": "running"`) and a late result (one sent afterward for the same call) both follow the `content` rules of any `tool_result` block.

Your slow tool hits the single exception: neither kind of result can contain `tool_reference` blocks. To return those blocks, let the tool finish, then send them in one final result as the call's first result. In practice, that particular call is answered the ordinary way, with no running result ahead of it.